# Feature Profile: The Enterprise Admin Console for Claude Desktop on 3P

After a move from Claude Enterprise to Claude Desktop on 3P, where inference runs on a third-party provider, admins own the cloud account, device configuration, cost controls, and monitoring. The Enterprise Admin Console is a web-based way to manage the app's settings. The alternatives are an MDM profile and a bootstrap server, and the console is the one to evaluate first.

**What it gives you**

- Changes without running a server or pushing a profile each time.
- Users, groups, SSO, SCIM, and permission policies for each group. With MDM or a bootstrap server, access is instead controlled through those tools and the cloud provider's identity tools.
- Claude in Chrome.
- Usage analytics, which is optional and starts out off. Cost attribution is a separate matter, and the tools for it vary by provider.
- The option to enable the Compliance API for recording administrator activity.

**What it asks of you**

- `api.anthropic.com` must be reachable every time the app launches. A device that cannot reach it cannot connect to your provider until it can.
- `claude.ai`, `hcaptcha.com`, and `*.hcaptcha.com` must be open for sign-in.
- Users hold an Anthropic account to sign in.

**What to watch for**

The inference connection is set for the whole organization. The Compliance API also reaches widely: once turned on, it records in every organization that shares your parent organization, so review what it captures beforehand.